**Jumping to a chat that Claude found**

*Claude searched my history and found the task I was after. Now I'd like to open it myself. Do I have to hunt for it by hand? I'm on Claude Desktop on 3P.*

Not if you run Claude Desktop 20.10192.0 or later. In those versions of Claude Desktop on third-party (3P), you can ask Claude for a link to a chat or task that its search found. A request such as "give me a link to that task" is enough. When you click the link, the chat or task opens in Claude Desktop. The search is the feature with which Claude finds and reads your other chats and tasks on the device.